**Python SDK, Claude Managed Agents: what's the code to swap in a new GitHub token for a repo on a live session?**

It takes two calls in the Managed Agents beta. First list the session's resources to find the ID of the mounted repository, then update that resource with the new token:

```python
listed = client.beta.sessions.resources.list(session.id)
repo_resource_id = listed.data[0].id

client.beta.sessions.resources.update(
    repo_resource_id,
    session_id=session.id,
    authorization_token="ghp_your_new_github_token",
)
```

Note the argument order on `update`: the resource ID goes first as a positional argument, while `session_id` and `authorization_token` are keyword arguments. This example picks the first listed resource, `listed.data[0]`, whose ID looks like `sesrsc_01ABC...`. With several repositories mounted, use the ID of the one whose token you are replacing.